**Q: I've been working on tool poisoning in MCP deployments and it seems two groups care about it, Enterprise and Security. Aren't they duplicating each other?**

They share the topics but look at them from different angles. In the Model Context Protocol (MCP) community, the Enterprise Interest Group (IG) and the Security IG both have an interest in runtime security, tool poisoning and credential management. The Enterprise IG takes the organizational and governance dimensions. The Security IG concentrates on threat models and protocol-level mitigations. A threat model for tool poisoning, or a protocol mitigation for it, matches the Security IG's focus, while questions of how an organization governs that risk match the Enterprise IG's.